**Q: In our Claude API latency PR, someone labeled a change "measured" because they ran a stopwatch on it. Is that the correct label?**

No. "Measured" requires two things: the change was timed, and it was checked on the project's eval, the test set that scores answer quality. A stopwatch alone covers only the first.

Each latency change to a Claude API application gets one of three tags:

- *measured*: timed, and checked on the eval.
- *quality not checked*: timed at most, with no eval result behind it.
- *proposed*: still only a proposal.

Your teammate's change belongs under "quality not checked" until it has been through the eval. If the project has no eval at all, changes stay proposals and any timings carry the "quality not checked" label.